A `pending` invite consumes a seat when a Claude Enterprise organization's plan draws members from a finite pool of purchased seats. The seat is taken while the invitation is still unanswered, not only after acceptance. Three events return it to the pool: the invite is withdrawn, the invite expires, or the person joins and is later removed as a member. Invites and members can both be managed with the Admin API.